**How to get started with the Validity Engage plugin for Claude**

The Validity Engage plugin brings data from Validity Engage into Claude. Getting it into use involves an account, a marketplace listing and a sign-in.

**Confirm the account.** The plugin requires an authenticated Validity account, so check that you have one before going further.

**Add the plugin.** Its Claude marketplace listing is at https://claude.com/marketplace/plugins/validity-engage. The listing carries an "Add to Claude" link, which opens in a new tab.

**Sign in.** Use your Litmus login. That is the login with which users of this plugin authenticate their Validity account.

**Learn the tool names.** The plugin provides five tools, named `show_email_preview`, `get_weekly_trends`, `get_user_profile`, `engage_suggestions` and `ask_ValidityEngage`.

**Know where the data originates.** What the plugin shows in Claude comes straight from Validity's APIs: the plugin pulls it from there and surfaces it in Claude.

**Keep requests within scope.** Inbox placement, Deliverability, and Competitor Intelligence & Inspiration are the kinds of data that the plugin retrieves. A user who wants to look at Deliverability data, for example, is asking for something the plugin covers. A user who wants Pre-send QA is not, since the plugin does not currently support it. Access is also read-only, which limits the plugin to retrieving data.